A researcher with no data prepared can still get a grant tradeoff chart from Claude in a Claude.ai chat: a description of the funding landscape is enough, and Claude can populate the points from its knowledge of the major programs. Any such point should be confirmed on the program's page before writing. For a chart built on the researcher's own pipeline, the thing to provide is a spreadsheet of amounts, rough success rates and deadlines, attached to the conversation.